**Writing a handoff ticket: the cloud team builds the Azure Key Vault key and someone else enters it in Claude. Which values go in the ticket?**

Three: the vault URI, the key name, and the tenant ID. For a customer-managed encryption key (CMEK), the person registering it types these into **Vault URI**, **Key name**, and **Tenant ID** in the add-key dialog, and those fields are the same on Claude Platform and Claude Enterprise. A note about two other details will save a round trip. The **Client ID** field is left empty. The dialog box also shows an **Organization tag**, and the key must already carry that tag before anyone clicks **Add**. The cloud team can read the URI and tenant from the vault:

```bash
az keyvault show --name <your-vault-name> \
  --query "{uri:properties.vaultUri, tenantId:properties.tenantId}"
```